**Q: What are my options for running Claude Code somewhere it can't touch everything on my machine?**

Claude Code can run in six kinds of isolated environments: the built-in sandboxed Bash tool, the sandbox runtime, a dev container, a custom container, a virtual machine, and cloud sessions. They range from a lightweight per-command sandbox to a fully separate virtual machine. The sandboxed Bash tool and the sandbox runtime work on the host operating system without containers, while the other four use a container or VM.

Isolation limits two things: which files a session can change, and what it can reach on the network. It matters most when you let Claude work with fewer permission prompts or leave it running unattended.